**Q: Biggest use cases for Claude Cowork?**

Business operations and content creation. Anthropic's July 7, 2026 announcement named those as the largest categories of Claude Cowork usage and said that together they made up roughly half of all usage. It gave three examples. In one, Claude reconciles a quarter's spend and drafts the variance memo. In another, a folder of contracts becomes a renewals tracker with the risks flagged. In the third, Claude builds a client deck from call transcripts and pipeline data. Anthropic called these tasks "the work around the work," meaning jobs that seldom appear in a job description yet take up a large share of everyone's week.